**Two teammates disagree: one says cached prompt reads cost 5% of input, the other says 10%. Who's right?**

Each is right about some models, because the prompt caching read rate varies across Claude models. As a share of the model's base input price:

- **10%:** Claude Opus 5
- **5%:** Claude Opus 5.6, Claude Opus 5.5, Claude Sonnet 5.6 and Claude Sonnet 5.5
- **2.5%:** Claude Fable 5.2, Claude Mythos 5.2, Claude Fable 5.1 and Claude Mythos 5.1

Apply the percentage to each model's own input price. Per million tokens, Claude Opus 5 reads cost $0.50 (10% of $5), Claude Opus 5.6 reads cost $0.20 (5% of $4), and Claude Fable 5.2 reads also cost $0.20 (2.5% of $8).